**What an export leaves on the old device (Claude Desktop on 3P)**

An export from Claude Desktop on third-party (3P), used to move a user's data to a new device, leaves certain secrets behind. Sign-ins, connector tokens, and saved provider API keys stay on the old device. So do the values of environment variables for the local MCP servers that users added, although the zip file does contain the variable names. Passwords or API keys written inside exported content, such as sessions or MCP server arguments, are still copied into the unencrypted file.